Kenji leads a game studio's tools team, and one of his programmers has asked a direct question: if their build agent sends feedback to Anthropic, what protects it, and does it train a model? The agent runs on the Claude Agent SDK, the toolkit for building AI agents with Claude Code's capabilities.

Anthropic has implemented several privacy safeguards for data from the Claude Agent SDK. They include limited retention periods for sensitive information, restricted access to user session data, and clear policies against using feedback for model training. Feedback here includes usage data, associated conversation data, and submissions through the `/bug` command. Kenji passes those points on, along with the places that hold the full details: the Commercial Terms of Service (https://www.anthropic.com/legal/commercial-terms) and the Privacy Policy (https://www.anthropic.com/legal/privacy).